Marking every property as `required` prevents lost values in structured outputs on Claude 5.5 and earlier models, including Claude Mythos Preview. For a value that the input might lack, allow `null`, for example with the type array `"type": ["string", "null"]`. Each property that allows `null` counts toward the limit of 16 parameters with union types per request. A schema that keeps optional properties should list them after the required ones, since these models can't go back to a skipped optional property after writing a later one.